A librarian who runs an after-school gaming club likes to know what an add-on contains before he installs it. He is looking at House Blueprints for Minecraft, a plugin in the Claude marketplace that turns a request such as "a cottage" into a build plan. Its listing answers his question under "What's included", which names two components. The first is Pagespool for Litemapy, which connects to api.pagespool.com. The second is house-blueprints, meant for use when someone wants to build something in Minecraft and needs help such as a design or a schematic. For his notes, he can record both names and the address api.pagespool.com.